Renata manages IT for a design agency whose employees have personal Claude accounts on the company's email domains. She had a date on her calendar for when those accounts would be migrated, but a colleague says the date has changed, and she wants to know when and in which direction.

The Compliance API activity feed answers this through the `domain_claim_deadline_updated` activity, which records that Anthropic staff or an automated process moved the migration deadline of a pending domain claim.

```
GET /v1/compliance/activities?activity_types[]=domain_claim_deadline_updated
```

Each record names the claim in `domain_claim_id` (for example "dclm_01Ab...") and has an `action` of `"extended"` (moved later), `"shortened"` (moved earlier) or `"unspecified"`. Renata compares `previous_deadline_at`, the deadline before the change, with `deadline_at`, the deadline after it. Both are optional date-time fields that can be null, so her check has to allow for missing values.